**Unsupported and supported starting points for sign-in**

Clicking the Claude for Government tile in Microsoft My Apps, or in any identity provider's app portal, is not a supported way to sign in. The same goes for the sign-in test in a provider's admin console. Sign-in has to begin on the Claude side, which then redirects the person to the identity provider. That means opening the web portal in a browser or using a Claude app; in Claude Desktop, the option to choose is **Sign in with your organization**.